**Design note: Anthropic-side setup for calling Claude from GitHub Actions**

*Approach.* Our CI jobs will reach the Claude API through Workload Identity Federation (WIF). Each workflow run asks GitHub's hosted issuer (`https://token.actions.githubusercontent.com`) for a signed identity token and exchanges it with Anthropic. What comes back is a short-lived access token, and that is the credential the jobs use on their API calls.

*Access required.* Whoever does the setup needs rights in two places. In GitHub, they must be able to change the repository's workflow files and grant the `id-token: write` permission. In the Claude Console, they must be allowed to create service accounts, federation issuers and federation rules for our Anthropic organization. They also need the organization ID, which can be looked up at `platform.claude.com/settings/organization`, the Console's Organization page.

*How resources get created.* There are two routes, and both take the same issuer and rule values. The Console route begins on the Workload identity page (`platform.claude.com/keys/workload-identity`): click **Connect workload**, choose the **GitHub Actions** tile, and the wizard registers the issuer, then creates a service account and a federation rule. The other route is to send the values to the Admin API.

*Signing keys.* The federation issuer is the Anthropic resource that represents GitHub as a token source. We set its `jwks` type to `discovery`, since GitHub makes its OIDC discovery document and JWKS key set publicly available:

```json
{
  "name": "github-actions",
  "issuer_url": "https://token.actions.githubusercontent.com",
  "jwks": { "type": "discovery" }
}
```

Key rotation by GitHub needs no action from us, because Anthropic refreshes the keys automatically.